**`None` as a tag value in the Python SDK**

`None`, given as a tag key's value in `projects.tags.update`, is sent as `null` and removes that project tag from a claude.ai project. The call is part of the beta Admin API for Claude Enterprise. Removal has a permanent effect on reports: usage during the time that the project has no value for the tag key stays untagged, even once the tag is set again. If the tag key or value is archived, the tag can't be set again at all.

```python
client = anthropic.Anthropic()

client.beta.organization.apps.projects.tags.update(
    "claude_proj_01KGp4eZNug9ri4kE35RSppq",
    tags={"team": None},
)
```